**Where to begin with the Claude Managed Agents API**

Newcomers to Claude Managed Agents can learn the basics by having an agent repair three bugs planted in a `calc.py` package. Along the way they create an agent, an environment and a session, mount files, and work with the streaming event loop. That entry-point walkthrough is in the Claude Cookbook, dated April 2026, as "Managed Agents tutorial: iterate on a failing test suite".